**Q: I never remember which wrapper class matches which property when clearing tool uses with Claude from C#. Is there one shared type for the numbers?**

No, each setting on `BetaClearToolUses20250919Edit` has a type of its own. This class is the beta context editing rule in the Claude API C# SDK that clears tool uses, and its three settings pair up like this:

```csharp
new BetaClearToolUses20250919Edit
{
    Trigger = new BetaInputTokensTrigger(30000),
    Keep = new BetaToolUsesKeep(3),
    ClearAtLeast = new BetaInputTokensClearAtLeast(5000)
}
```

Each type name ends with the name of the property it fills, which helps with recall. The values `30000`, `3` and `5000` are examples. All three settings are optional, so you can omit any or all of them. Send the request through `client.Beta.Messages.*` with `Betas = ["context-management-2025-06-27"]`.